**Reading, sending and streaming a session's events on Bedrock**

A client working with a Managed Agents session on Amazon Bedrock (beta API) can do three things with events. To fetch them as a list, it calls `GET /anthropic/v1/sessions/{session_id}/events`, known as List Events. To deliver events to the session, it uses the same path with a different method, `POST /anthropic/v1/sessions/{session_id}/events`, which is Send Events. To receive events as a stream, it adds `/stream` and calls `GET /anthropic/v1/sessions/{session_id}/events/stream`, the Stream Events endpoint.